A Claude user visiting Anthropic's course site may wonder why they are asked to sign in again. The reason is that the site, Claude Academy, has its own address. Clicking "Sign in" there redirects to claude.ai for a one-time approval and then returns. No separate Academy identity exists to maintain, since the Claude account serves as one. If sign-in fails because the person has no Claude account, creating one at claude.ai comes first.